**Checks before moving Claude Enterprise inference to the US**

Before changing where its inference runs, a Claude Enterprise organization should consider whether its contract includes US-only terms or whether it opted out of global routing earlier. If either is true, Anthropic advises contacting the account team first to confirm settings and pricing. The switch in question starts in the off position by default, and the path to it is Organization settings > Data and privacy > US-only inference.